A student teacher's supervisor keeps asking how she will know, partway through a document analysis lesson, whether the class is ready to write. Her usual answer is that she will walk around and watch.

That answer would fail the standard in Anthropic's `k12-lesson-differentiation` skill. The Formative Check section of its social studies teacher plan requires a mid-lesson checkpoint, which is a specific check during sourcing or analysis work that names its trigger or artifact. The skill states that "Circulate and observe" does not pass.

Its example shows the expected detail: "After students complete the sourcing organizer, collect and scan: if fewer than half identified the author's purpose, pause and model the HAPP frame with a think-aloud before the claim paragraph". The artifact is the organizer, the trigger is fewer than half succeeding, and the response happens before students write. The checkpoint is one of two required elements, alongside an exit ticket.